**Confirming a plugin's config, scripts and tools before running**

Before running an analysis, a Claude Code plugin command can confirm that the plugin is fully set up. Three checks on paths inside the plugin directory (`${CLAUDE_PLUGIN_ROOT}`) cover a config file, a scripts directory and an executable tool:

```bash
test -f ${CLAUDE_PLUGIN_ROOT}/config.json
test -d ${CLAUDE_PLUGIN_ROOT}/scripts
test -x ${CLAUDE_PLUGIN_ROOT}/bin/analyze
```

The frontmatter permits them with `allowed-tools: Bash(test:*)`. Any failed check means the command reports the missing components and installation steps instead of continuing. The plugin-dev plugin's command-development reference in anthropics/claude-plugins-official names this Plugin Resource Validation.